**My Claude Tag allow entry covers `status.example.com` with default settings. A `POST` doesn't match it, so it falls back to the sandbox's open network setting, right?**

No, Agent Proxy (Claude Tag's network layer) refuses it. The general fallback does exist: when no domain entry or credential matches, the request follows the network access setting of the channel's environment, the sandbox that Claude works in.

Your host is the exception. Once an entry names a host and allows only some methods or paths, unmatched requests to that host are refused. A default allow entry is method-limited, permitting just `GET`, `HEAD`, and `OPTIONS`. List `POST` in the entry's match fields if you need it. This applies to the beta Claude Tag API, available to Claude Enterprise organizations only.